**Q: A teammate says `.claude/commands/` is the old way and Claude Code loads skills through some different mechanism. Is that true?**

Your teammate is half right. The command-development skill, part of the plugin-dev plugin in Anthropic's claude-plugins-official repository, does call the `.claude/commands/` directory a legacy format. It says new skills should use the `.claude/skills/<name>/SKILL.md` directory format, and it points to the `skill-development` skill for that preferred format.

The claim about loading is mistaken, though. According to the command-development skill, both formats are loaded identically, and file layout is the only difference between them. A command in the legacy format is a Markdown file such as `.claude/commands/review.md`, while the newer format gives each skill its own named directory containing a `SKILL.md` file.